Before approving a new tool, a supervising partner named Adaeze wants to know what keeps its work from slipping out unchecked. Her worries are citations nobody can trace, silent guesses about which state's law applies, and documents sent too early.

The README of Claude for Legal, Anthropic's repository of legal plugins and agents, says every output is a draft for attorney review and describes four guardrails that reflect this status. Every citation carries source attribution. Defaults are conservative on privilege and on subjective legal calls. Jurisdiction assumptions are surfaced. Explicit gates stand before anything is filed, sent or relied on. Three of these match the concerns Adaeze raised directly. The README adds that a lawyer still reviews, verifies and takes professional responsibility, since the plugins speed that review without replacing it.